When an uploaded TRES Finance XLSX export cannot be matched to a known report type, Claude is instructed to say so and ask the user to confirm what the report is. Before reaching that point, Claude is told to treat the workbook's tab names as its main clue to the report type. Both instructions come from the tres-report-analyzer skill in the TRES Finance plugin for Claude Code.